Two weeks after analyzing old Property finals with Claude, Deshawn wants to reread the result before building his final study calendar, but the chat is long and he cannot find it. He had used the exam-forecast skill from the claude-for-legal law-student plugin, which writes its forecast to a file as well.

The path follows this pattern:

```
~/.claude/plugins/config/claude-for-legal/law-student/exam-forecasts/[class]/forecast-[YYYY-MM-DD].md
```

Each class has its own folder in place of `[class]`, and the file name carries a date in year-month-day form. Deshawn looks in the folder for his Property class and opens the Markdown file. The saved forecast is framed as a weighting heuristic rather than a prediction: it suggests how to divide review time based on past exams, and it does not claim to know what the upcoming exam will ask.